Strict schemas are house style at an edtech company, so its sync service for cloud conversations with Claude declares closed lists of allowed values and rejects any record with an extra key. A reviewer asks what happens when Anthropic adds something.

The sync would break. For remote sessions from the Compliance API (`GET /v1/compliance/apps/sessions/remote`), `status` is currently one of `pending`, `active`, `paused`, `archived`, or `failed`, and `product_surface` is `null` or a string such as `claude_projects`, `cowork_remote`, or `claude_tag`. New statuses and product surfaces can ship, so handlers should pass unrecognized values through and ignore fields they do not expect.

The developer stores both fields as plain strings, gives each switch a default branch that keeps the record, and turns off rejection of unknown keys. The endpoint is available only to Claude Enterprise organizations, with a Compliance Access Key scoped `read:compliance_user_data`.